Several times a week, Claude tells Bertrand that a task on his data-import scripts is complete, and he replies, "Did you run the tests?" He has started keeping that question in his clipboard.

Claude Academy's AI-native SDLC playbook handles this by making verification part of "done." The instruction lives in CLAUDE.md, the file that holds instructions for Claude, so Bertrand writes it there instead of repeating it in each conversation:

```markdown
Run the tests before reporting a task complete, and show the output.
```

The sentence asks for two things. Claude runs the tests before it reports completion, and it shows the output, so Bertrand reads what the test run actually printed. This is one step in giving Claude a feedback loop, a way to verify its own work before an engineer sees it.